A newly hired head of customer success at a software company spends her first weeks jumping between systems to learn what is happening with each client. She already works in Claude and would like to ask about customers there, get ready for her calls there, and hand off some of the repeated work.

Cora, a plugin listed in the Claude Marketplace, is aimed at this situation. Its listing says that connecting Cora brings a company's entire customer operation into Claude, and it sums up the plugin in three parts: "Query all your customer data. Prep for every meeting. Run agents that do the work." Those three parts match her three wishes: questions about customer data, meeting preparation, and automation through agents. To start, she uses the "Add to Claude" link on Cora's Marketplace page and connects Cora.